**`handleJoinError()` in the Session Join Pattern**

`handleJoinError()` is the Zoom plugin's helper for diagnosing a failed join in the web Zoom Video SDK. It takes the text of `error.reason` or `error.message` and looks for four substrings in turn: "signature", "Session", "password" and "Permission". They point to an invalid signature, a session that was not found, an invalid password and denied camera or microphone access.

```javascript
const errorMessage = error.reason || error.message || 'Unknown error';

if (errorMessage.includes('signature')) {
  console.error('Invalid signature - regenerate JWT');
} else if (errorMessage.includes('Session')) {
  console.error('Session not found - host may not have started');
} else if (errorMessage.includes('password')) {
  console.error('Invalid password');
} else if (errorMessage.includes('Permission')) {
  console.error('Permission denied - check camera/mic access');
}
```